**Q: I'm seeing `decision=cancelled`, `source=user_abort` in Claude Code traces. That's a user denying the tool, correct?**

No, a denial is `reject`. On the `claude_code.tool.blocked_on_user` span in Claude Code's OpenTelemetry traces (beta), `decision` is `accept`, `reject` or `cancelled`. The value `cancelled` means Claude Code stopped waiting for a permission decision and didn't run the tool.

The `source` attribute depends on the outcome. For `accept` or `reject`, it says where the decision came from, such as `config`, `hook` or `user_temporary`. For `cancelled`, it says what ended the wait before any decision. With `user_abort`, a message needing immediate delivery interrupted the turn while the permission prompt or auto mode check was pending, for example when a user sends a queued message immediately during an auto mode check.